The AWS CLI is part of the setup for Claude on Amazon Bedrock's `bedrock-runtime` endpoint, at version `2.13.23` or newer. Setup assumes an AWS account that already has programmatic access configured. Credentials are set with the AWS configure command, or found in the AWS dashboard under **Command line or programmatic access**, where a modal window gives directions. This command verifies that they work:

```bash
aws sts get-caller-identity
```